**What if my hook doesn't crash but is just too slow? Does the block setting matter then?**

A Claude Agent SDK hook callback that exceeds its timeout follows the hook timeout rules. The limit comes from the matcher's `timeout` option, in seconds; when you omit it, Claude Code applies the event's default timeout.

The block setting does affect two events here. With `onFailure: "block"` in TypeScript or `on_failure="block"` in Python, a timeout also blocks `PreCompact` and `Elicitation`. On `PostToolUse`, which fires after a tool call succeeds, Claude reads the tool's original output after a timeout and gets no failure feedback.

Using the option requires TypeScript Agent SDK v0.3.317 or later, or Python Agent SDK v0.2.177 or later.